The 3-statement-model skill's SEC filings reference, in Anthropic's anthropics/financial-services repository, gives handling rules for common filing variations. When depreciation and amortization (D&A) is embedded in cost of goods sold (COGS) or selling, general and administrative (SG&A), it is pulled from the cash flow statement. Material "Other" line items call for checking the notes for a breakdown. Restatements are handled by using restated figures and noting them in assumptions. A fiscal year that differs from the calendar year is labeled with its fiscal year end, e.g., FYE Jan 2025.